An amateur astronomy app lets Claude process observation logs, yet every chore, even listing a folder, comes out wrapped in a Python script. The developer also keeps passing along a beta header that nobody remembers adding.

Both quirks trace to one setting. The app uses `code_execution_20250522`, the legacy type of the code execution tool. That type supports Python only and was paired with the beta header `code-execution-2025-05-22`. Its replacements, `code_execution_20250825` or later, support Bash commands and file operations and require no beta header. In the Python SDK, the tool entry becomes:

```python
tools=[{"type": "code_execution_20250825", "name": "code_execution"}]
```

The `code-execution-2025-05-22` header can be dropped, and existing Python execution keeps working as before. If the app parses responses programmatically, its handling needs a review, since results change from `code_execution_result` to `bash_code_execution_result` and `text_editor_code_execution_*_result`.